**Q: I'm working with a very large data file, and Claude Code says it's too large to edit. Does that mean that Claude can't modify this file at all?**

No, Claude can still change it by another route. Claude Code has two messages for this situation: `The existing file is too large to overwrite (1GB limit)` and `File is too large to edit`. The first names a 1GB limit on overwriting an existing file.

Both have the same fix, which is to ask Claude to change the file with a shell command. Describe the change you want and say how to make it, for example: "Apply this change to the file with a shell command."